**Glossary of data terms for Claude Models on Google Cloud (Google managed)**

**Data handling.** Google Cloud governs it for this offering. Its "Agent Platform and zero data retention" page gives the details.

**Covered Models.** These models require 30-day data retention unless you qualify to use them with zero data retention, a question for your account team. Claude Opus 5.6 is a Covered Model, and data sharing is how you meet its requirement. Each other Covered Model has enablement steps on its own page, reached from Google Cloud's "Anthropic's Claude on Google Cloud models".

**Data sharing.** This setting gives Anthropic access to your prompts to Claude Opus 5.6 and the responses it returns. Leave it off if you need zero data retention.

**Advanced AI Safety Addendum.** Consenting to it in Model Garden, for your project, is the first step in turning on data sharing for Claude Opus 5.6.

**Model card.** The second step happens on the Claude Opus 5.6 card, where you click **Enable**, answer the questions, and accept the terms.

**Private offer.** Holders of one accept it in Cloud Marketplace in place of the model card step, and they enable the model's location through the `enableModel` API.

**`setPublisherModelConfig`.** This request completes data sharing for each location you use, and it is also where logging changes are made.

**`loggingConfig`.** Request-response logging is a setting apart from data sharing. Passing `loggingConfig` as the `updateMask` when you change logging keeps data sharing on.

**VPC Service Controls.** A project that it protects has data sharing blocked by default. Filing a Google Cloud support case is how you have it allowed.